Cache hit prices in dollars vary across recent Claude models. A hit is a retrieval of content stored by prompt caching. Per million tokens it costs $0.10 on Claude Sonnet 5.6 and Sonnet 5.5, $0.20 on Claude Opus 5.6, Opus 5.5, Fable 5.2 and Mythos 5.2, and $0.25 on Claude Fable 5.1 and Mythos 5.1. The $0.20 group gets there in two ways: 0.05x of a $4 base input price for the Opus models, and 0.025x of $8 for Fable 5.2 and Mythos 5.2.